**Why EFS tracking needs a scheduled check**

A scheduled check catches Enterprise Frontier Safeguards (EFS) changes that webhooks on Claude Platform don't report. Deleting a user profile is silent, and so is the decline of a profile that has no EFS approval. When the platform marks a customer and the status moves to `pending`, nothing is sent either. Delivery leaves gaps too: changes that happen before the webhook endpoint is registered, while it's disabled, or whose last delivery retry fails go unreported. In all of these cases the platform receives no `user_profile.program_status_updated` event.